Comparing Anthropic's own Claude API with Microsoft Foundry shows no difference in the stated availability of direct prompting: both read "Available", and both extend to all models. An application that sends standard requests and reads Claude's responses can therefore target either platform as far as that status is concerned. The feature being compared is the Messages API, one of Anthropic's two ways to build with Claude alongside Claude Managed Agents.